**Q: I'm writing error handling for calls to Claude's Usage & Cost Admin API. Which failures does the Claude Cookbook's Python wrapper single out?**

Its request method sets a 30-second timeout and distinguishes two status codes. HTTP 401 is treated as an invalid API key or insufficient permissions and becomes a `ValueError`. HTTP 429 is treated as a rate limit exceeded, to be retried later. Any other HTTP error is raised as a general API error.

```python
try:
    response = requests.get(url, headers=self.headers, params=params, timeout=30)
    response.raise_for_status()
    return response.json()
except requests.exceptions.HTTPError as e:
    if response.status_code == 401:
        raise ValueError("Invalid API key or insufficient permissions") from e
    elif response.status_code == 429:
        raise requests.exceptions.RequestException(
            "Rate limit exceeded - try again later"
        ) from e
    else:
        raise requests.exceptions.RequestException(f"API error: {e}") from e
```

The method raises on 429 without retrying, so retrying is left to your calling code.